**Q: I pay for Claude myself, so I figured IT wouldn't need to be involved in adding it to my work Outlook. Is that right?**

Not necessarily. Claude for Outlook can depend on your organization's Microsoft 365 administrator at two points. The first is installation: the administrator may need to allow you to install store add-ins, or may need to deploy Claude for Outlook for you.

The second is mailbox access. Features that look beyond the email you have open, such as inbox triage, search, and free/busy lookups, need a one-time approval to read your mailbox. In some organizations only an administrator can give that approval, so having the add-in installed may not be enough to use those features.